**Before we split dev and prod into separate Claude workspaces, what stops being shared between them?**

Each of these resources is scoped to a workspace:

- Files created through the Files API.
- Message Batches created through the Batch API.
- Skills created through the Skills API.

A Claude API request can only access resources in the workspace it runs in, so a request in prod can't reach a file, batch or Skill that was created in dev. Anything prod needs has to exist in the prod workspace.

Prompt caches are isolated by workspace too, on the Claude API and on some cloud platforms. Where that isolation applies, a prompt cached by dev traffic isn't available to prod traffic.